The team behind a travel-booking agent on the Claude API has one narrow worry and one broad one. The narrow worry is that the system prompt and tool descriptions have grown messy over a year of edits. The broad worry is the total bill. The developer is unsure whether one review covers both.

Two `/claude-api` subcommands apply, with different reach. `prompt-audit` examines the prompt surface alone: prompts, skills and tool descriptions. `cost-optimize` is the whole cost pass over request shape, caching, loop structure, output, batching, effort and model, and it runs the prompt audit as one sub-lever of input hygiene.

If the messy prompts are the only concern, `prompt-audit` fits. If the bill is the concern, the developer runs `/claude-api cost-optimize`, which includes that audit along with the levers that the audit alone never examines.